**Is the list of topics Claude holds for review fixed, or can our company add to it?**

You can extend it. In the Claude Tag admin settings at `claude.ai/admin-settings/claude-tag`, the **Personal connectors** tab includes **Sensitive information requiring review**, which displays examples of what the sensitive-content check looks for. That check screens results from members' own claude.ai connectors before they post to a Slack channel. Under **Additional topics**, an Owner can write in the organization's own subjects, such as "Board meeting notes are confidential". From then on, Claude holds results touching those topics so the person who asked can review them first.